A `thinking` content block is a part of a Claude Messages API response that can appear before the `text` blocks when thinking is on. Its presence is not guaranteed. Under adaptive thinking, a model such as Claude Opus 5.6 can skip thinking for a request that doesn't need it, and the block is then absent. Select blocks by `type`, as this Python SDK code does:

```python
import anthropic

message = anthropic.Anthropic().messages.create(
    model="claude-opus-5-6",
    max_tokens=1024,
    messages=[{"role": "user", "content": "Hello, Claude"}],
)
print(next(block.text for block in message.content if block.type == "text"))
```